**Moving Claude apps gateway on ECS Fargate to a new hostname**

A new hostname for Claude apps gateway, the private endpoint for Claude Code sessions, takes effect on ECS Fargate through a new image. The worked AWS example bakes the config into the image at `/etc/claude/gateway.yaml`, and its Amazon ECR repository uses immutable tags, so an existing tag cannot be re-pointed. The sequence is to rebuild the image, push it under a new tag, register a new revision of the task definition, and then redeploy. Follow it after each change to `public_url` in the `listen` block of `gateway.yaml`.